Purpose, owner and version are three of the fields in the internal registry that an enterprise should maintain for its Agent Skills. Purpose states which workflow the Skill supports. Owner names the team or individual responsible for maintenance. Version records the version that is currently deployed. Every Skill gets its own entry, and the organization documents these details when it deploys the Skill.